**User types mid-task: cancel the agent's turn or not?**

*Someone adds a request while my Claude agent is running tests. Right now I abort and restart. Surely there's something better?*

Keep the loop going. In the Claude Messages API, append a `role: "system"` message right after the `user` message that delivers the `tool_result` blocks, ahead of Claude's next turn:

```json
{
  "role": "user",
  "content": [
    { "type": "tool_result", "tool_use_id": "toolu_01", "content": "12 passed, 0 failed" }
  ]
},
{
  "role": "system",
  "content": "The user sent the following message while you were working: also update the changelog before you finish."
}
```

On supported models such as Claude Opus 5.6, this relays the input without restarting the turn. Claude Sonnet 5.5 and Claude Haiku 5.5 are the exceptions. For those two, add the user's words as a `text` block after the last `tool_result` in the same `user` message.